Miriam Onyango replaced an outdated set of credentials for her data team's `etl-*` Slack channels. She took the old set off first, added the new one, and then noticed that Claude's sessions were no longer assigned to the team's runners.

In Claude Tag, those credentials come in a bundle, and a channel rule attaches bundles to channels whose names match a pattern. A rule can hold a self-hosted environment only while it has at least one bundle. Removing the last bundle, from whichever page you do it, removes the environment too, and deleting the rule has the same effect.

The safe order is to add the new bundle first and remove the old one afterward. Miriam's rule now has a bundle again, so an Owner can open its page and choose the environment once more.